The supplier-caused flag is raised by root-cause-capa, the root cause investigation skill in Claude for Manufacturing. Its condition is that the leading candidate cause, among the ranked causal chains the skill proposes, points at purchased material. Raising the flag starts a sourcing action. The skill's quick start words the step as "Material implicated? Raise the supplier-caused flag for Chain 5".